**Q: I was going to write `from: everyone` in our Claude Approvals seats to keep things simple. Any catch? A person still has to look at the PR, surely?**

There is a catch: the check can pass with nobody reviewing. In `.claude/approvals.yml`, `seats` sets say how many accounts must approve, and `from` says who counts. If `from` includes Claude, for example through `bots`, `everyone`, or `bot:claude`, and every applicable verdict says `approves`, Approvals can count Claude toward that set.

```yaml
verdict:
  claude: approves
  seats: [{ count: 1, from: everyone }]
```

When that verdict applies and every other applicable verdict also says `approves`, Claude can fill the seat, and the **Claude Approvals** check can then pass without human review.